Streaming events from a beta Managed Agents session and streaming them from one of its threads use URL paths of different shape, so one cannot be derived from the other by analogy. For a session, `/events` comes before `/stream`. For a thread, `/stream` follows the thread ID directly, although the Anthropic TypeScript SDK method, `client.beta.sessions.threads.events.stream`, has `events` in its name. The two GET endpoints are these:

```
GET /v1/sessions/{session_id}/events/stream                # session
GET /v1/sessions/{session_id}/threads/{thread_id}/stream   # thread
```